A freelance developer is setting up a Zoom app for a nonprofit that wants monthly usage figures. While configuring the app, she has to decide which permission to request so that it can read those figures.

In Zoom's REST API, such a permission is called a scope. According to the Reports reference in the partner-built Zoom plugin for Claude, kept in the GitHub repository anthropics/knowledge-work-plugins, the required scope for viewing reports is `report:read`.

It is the only scope that reference lists, alongside endpoints such as `GET /report/daily` for daily usage and `GET /report/users` for active and inactive hosts. She therefore includes `report:read` in the app's scopes. For broader authorization choices, the same plugin offers the `/setup-zoom-oauth` workflow, which covers choosing the auth model, scopes and redirect flow for a Zoom app.